**Listing a memory store: top level only, no nested documents. Possible?**

Yes, with `depth=1`. The `depth` query parameter of List Memories, the Claude API's beta endpoint `GET /v1/memory_stores/{memory_store_id}/memories`, controls how far below `path_prefix` the listing goes. The default is `0`, which returns every memory below the prefix. A value of `1` lists only the direct children, and deeper memories are grouped into `memory_prefix` items, which are directory markers that stand in for them. The maximum is `1`, so you can't request two levels with `depth=2`.

```bash
curl "https://api.anthropic.com/v1/memory_stores/$MEMORY_STORE_ID/memories?path_prefix=/notes/&depth=1" \
    -H 'anthropic-version: 2026-10-21' \
    -H 'anthropic-beta: agent-memory-2026-07-22' \
    -H "Authorization: Bearer $ANTHROPIC_API_KEY"
```

This request returns the memories directly under `/notes/`, plus markers for the directories beneath it.